A program director knows her policy team uses Claude all day, yet the cost export shows zero spending for most of them. Their token counts are in the millions, and she suspects the export is dropping rows.

Her agency buys seats, and that explains the zeros. In the Claude for Government Analytics API (beta), the estimated cost in `amount` covers only usage on self-managed tiers. Usage on Anthropic-managed tiers is covered by the seat price, so it adds `0` to `amount`. The API's token and request figures still include that usage.

To see how heavily seat holders use Claude, she calls `/gateway-api/v1/organizations/analytics/usage` with `group_by[]=actor` and reads `total_tokens` and `requests`. She uses `/cost` only for self-managed usage, treating its US-cent figures as estimates and not as the invoice.